**Q: Two routes keep coming up for using MCP with Claude, a "connector" and "building a client." Which one do I look at?**

That depends on what you want to own. MCP stands for Model Context Protocol. If your goal is to connect Claude to MCP servers, look at the MCP connector on Claude Platform, which exists for that purpose.

If you would rather write the client side yourself, the place to start is the Model Context Protocol project's own guide to building an MCP client, found at https://modelcontextprotocol.io/docs/develop/build-client.

Put simply, the connector is Claude Platform's way of reaching MCP servers, and the guide serves developers who want an MCP client of their own making.